Cowork is a desktop agent mode for Claude. In this mode Claude creates files, runs code, and automates workflows. Administrators of a Claude Enterprise organization can enable and configure Cowork mode for their members. Anthropic also publishes guidance on using Cowork safely, which covers safety guidelines and sandboxing details.